Anthropic's privacy-preserving analysis tools are the basis for tools and processes that the company uses to filter or obfuscate sensitive data. A second measure concerns what Claude produces: Anthropic's research in post-training techniques helps to minimize the amount of personal data included in Claude's outputs. Anthropic describes both as privacy safeguards in model training for users of consumer products such as Claude Free, Pro and Max.